**"Resolved" showed up before "created"**

An engineer at a hosting company, Dmitri, saw his agent receive a later event ahead of an earlier one and suspected a bug in the MCP server. The behavior is expected with webhook delivery in the Model Context Protocol Events Extension (SEP-3415, created 2026-10-05, status Final).

The server retries each event independently, with exponential backoff, whenever the endpoint gives a non-`2xx` response. (`410` and `413` are treated as non-retryable.) This follows the convention of Stripe, GitHub, Shopify and the Standard Webhooks specification. If the first event failed once and was waiting for its retry, the second could land before it, and concurrent deliveries can also arrive out of order.

Dmitri's receiver needs two values. It uses the `webhook-id` header to discard retried deliveries that it already accepted. Where sequence matters, it orders events by the `timestamp` field in the body.